**Q: I saved a new version of our plugin in claude.ai, then fetched the plugin over the API, and `updated_at` still shows the old time. Did my save get lost?**

An unchanged timestamp doesn't mean that. The `updated_at` field on a `BetaPlugin` object, in the Plugins API for Claude Enterprise organizations, normally moves on a new version, but there is an exception for a version saved in claude.ai that waits for its content scan. Such a version moves `updated_at` when it becomes the served version (the one members get), and not necessarily when it is stored. To see whether a newer version is waiting, compare `latest_version_id` with `served_version_id`: they differ while the newest version is not being served.